A training coordinator asks a developer to find out which employees use Claude the most. The developer already has a credential that reports totals across the Claude for Government tenant, so he adds a per-person grouping to the request and gets a 400 error.

His credential is a tenant usage key (beta), which reads usage and estimated cost across organizations through the Analytics API. It doesn't work at the member level. These three Analytics API parameters return a 400 error with such a key:

- `group_by[]=actor`
- `actor_ids[]`
- `exclude_deleted_users`

For the coordinator's question, he needs an organization's key for the Analytics API, which is the way to get figures by member. For tenant-wide totals, he keeps the tenant usage key and leaves all three parameters out.